The deputy director of a regional water authority is retiring, and Amara, an Owner, opens the organization admin portal of their Claude for government organization to close his account. The option to do so on his card can't be selected.

The **Deactivate** action on the **Users** page is off for two kinds of people. For a Primary Owner, it stays off until their role is changed. For a tenant administrator, whose access is a separate tenant-level membership, it stays off until that admin access is removed.

The deputy director is a Primary Owner, and Amara can't remove that role as an Owner. Another Primary Owner can, and so can a tenant administrator unless the organization manages its own billing account. If he is the only active Primary Owner, a second person must be promoted before he is demoted.